`BetaComplianceReviewNoticeAction` is a type in Anthropic's beta Compliance API. It describes the action reported by a review notice of the `action_taken` kind, and it is one of three types:

```
BetaComplianceReviewWarningLetterAction
BetaComplianceReviewOrganizationBannedAction
BetaComplianceReviewOtherAction
```

The list is open to additions: according to Anthropic's documentation, new types can appear, so a caller should accept a type it does not know.